Letting researchers concentrate on science rather than paperwork is the goal behind a set of AI agents that handle operations for life sciences organizations, ranging from regulatory workflows and technical documentation to manufacturing and the supply chain. The company that makes these agents is Bluenote. Anthropic's case study lists it as a small North American business in the life sciences industry and names the Claude Platform as the product it uses to build on Claude.